**What to do with test results for a one-call Claude feature**

Missed replies in a test do not immediately call for a workflow of several code-ordered requests. A team whose Claude support replies fall short of its written standard first revises the instructions, the help articles, and the example replies that it sends. Replies that meet the standard call for no further building at all. In both cases the team's attention stays on the build it already has, the single Messages API request.